Sometimes a Claude Code cloud session has to send requests that carry a key, while the key itself stays out of the sandbox. In an Anthropic-hosted environment, you add the key to the cloud environment, and it gets attached to matching requests once they have left the session. Keys handled this way are called network secrets. Sessions routed to a self-hosted environment on your organization's infrastructure lack this feature.